**The `replayed` flag and the display**

`replayed` appears on `content_block_delta` events in streams that use Resumable Messages, the Claude API beta for pausing and resuming a turn. A value of `true` says that the paused response already returned this output, and `false` marks new output.

```json
{"type": "content_block_delta", "index": 0, "replayed": true, "delta": {"type": "text_delta", "text": "An ind"}}
```

A display skips such a delta if it has already shown that output, which keeps text from appearing twice.